"Add the piano too," a customer tells a moving company's quote agent just as their Wi-Fi flickers. The agent later prices the piano, yet the request never shows in the transcript. The developer's Python reconnect code had recorded every ID from the history as already seen, including an entry it declined to display because it had no processing time.

In Claude Managed Agents (beta), a history event with an empty `processed_at` is still queued, and the live stream sends it once it is processed. Recording its ID early makes that streamed copy look like a duplicate. Skip it before touching the dedupe set:

```python
seen = set()
for ev in history:
    if not ev.processed_at:
        continue
    seen.add(ev.id)
    yield ev
for ev in stream:
    if ev.id not in seen:
        seen.add(ev.id)
        yield ev
```

Here `stream` comes from `client.beta.sessions.events.stream(...)`, opened first, and `history` from `client.beta.sessions.events.list(...)`.